**One rule or many? How the compiler is told to decide**

A policy clause that names several values should become one rule using the `in` operator, while a clause that imposes several requirements should become a separate rule for each. Claude is also told to keep a rule's `scope` apart from its `when` violation and never to make up a field. For each clause it should try an operator first, fall back to a model-judged derived field, and mark the clause `uncompilable` last. In the Claude Cookbook content moderation guide, these instructions are among the six compilation rules in the compiler prompt.